`omits_unsupported_files` is an optional boolean on the Compliance API activity `design_systems_migration_started`, which records the start of a migration of Claude Design projects to claude.ai artifacts. It is true when the member who started a migration of the whole organization chose to publish projects without the files an artifact cannot hold, where those files were all that kept a project from being published whole. Otherwise it is absent, including on activities recorded before the field existed. A migration can leave files out in other ways that this field does not record.